# How to move Claude Code work between the cloud and your terminal

Claude Code can be reached from five surfaces, the term for any place you access it: the CLI, VS Code, JetBrains, Desktop and claude.ai. One engine runs behind all of them. What differs is where a session runs and which configuration it can read.

**1. Check what the work depends on.** A session on your machine reads your local CLAUDE.md, settings and skills. A cloud session begins from a fresh clone of your repository and doesn't read `~/.claude/` on your machine. If a task relies on something you keep only in `~/.claude/`, such as your user settings in `~/.claude/settings.json`, a cloud session won't pick it up.

**2. Send a local task out.** Use `--cloud` when you have a task locally and want it to run in the cloud.

**3. Bring a cloud session home.** Run the teleport command to pull a cloud Claude Code session into your local terminal:

```
/teleport
```

The two are opposites. `--cloud` goes from local to cloud, and `/teleport` goes from cloud to local.

**4. Treat integrations separately.** Slack and the Chrome extension aren't on the list of surfaces. Each is an integration that connects to a surface.

As an example, a developer hands a refactoring task to the cloud with `--cloud` before lunch. Afterwards she wants to continue it from her own terminal, so she runs `/teleport`.